A nonprofit admin who manages the organization's Claude settings may need a written reply to "how does Claude handle our data?", a single-page policy on AI use, and the confidence to invite colleagues. Anthropic addresses those three goals in one recorded session made for that admin. It can be watched on demand under the title "Claude for Nonprofits: An Admin's Guide to Data Handling and AI Policy".